Plotting is optional on an extra hillclimb results page, the static HTML page built beyond `report.html` for an eval hillclimb on a Claude app. A hillclimb improves the app round by round, and the page is complete with its variant and case tables even if it has no chart. When a chart is drawn, it plots only what was tried each round, and it keeps those attempts in order.